Meaningful errors are a best practice for tool functions, the plain functions you write for Claude to call. When a tool function fails, it should return an error that says what went wrong. The reason given in the Claude with Amazon Bedrock course is retry behavior: Claude will try to call your function a second time if it gets an error.